**Troubleshooting: a refusal retry that should earn fallback credit**

*Context:* Your application retries refused Claude API requests on another model and expects fallback credit, the beta feature that discounts such retries through a token in the refusal. Check the following conditions in order.

**Is the model supported?** Fallback credit supports `claude-fable-5-2`, `claude-mythos-5-2`, `claude-fable-5-1`, `claude-mythos-5-1`, `claude-fable-5`, `claude-opus-5-6`, `claude-opus-5-5`, `claude-opus-5`, `claude-sonnet-5-6` and `claude-sonnet-5-5`. The retry must go to a permitted fallback model.

**Is the platform supported?** The beta runs on the Claude API, Amazon Bedrock, Amazon Bedrock (bedrock-runtime), Claude Platform on AWS, Microsoft Foundry, and Claude Models on Google Cloud in both its Anthropic managed and Google managed forms.

**Did the retry come from the same caller?** Amazon Bedrock and Claude Models on Google Cloud (Google managed) have no workspaces, so on those platforms the token is tied to your caller identity.

**Was the retry prompt, and did it carry the token?** The window is 5 minutes. Send the same request, and copy the value of `stop_details.fallback_credit_token` from the refusal into the `fallback_credit_token` parameter of the retry.

**Which API is in use?** Only the Messages API offers fallback credit. If the refused turn occurred in Managed Agents, there is no fallback credit to redeem, and the turn is dealt with through the refusals and fallback approach.